Timing matters when removing the Claude API's beta advisor tool from a conversation. Consider an application that decides to stop advisor use just as a response pauses with an advisor call still waiting to run. The resume request has to list the advisor tool anyway, because the waiting `server_tool_use` block would otherwise have no tool definition to execute against. Leaving the tool out at that point gets the request rejected with HTTP 400 and the error type `invalid_request_error`.